`client.Models` is the home of the Models API in the Anthropic C# SDK. `List()` returns a page, and that page's `Paginate()` method is consumed with `await foreach`, yielding models whose identifier is in `ID`. `Retrieve` takes a model ID string and fetches that single model. Both calls are awaited:

```csharp
var page = await client.Models.List();
await foreach (var m in page.Paginate()) { Console.WriteLine(m.ID); }
var one = await client.Models.Retrieve("claude-opus-5-6");
```